The network dropped while a logistics-planning startup was saving a CSV from Anthropic, and now its developer can't tell whether the copy on disk is whole or cut short.

The file is a version of the zero data retention (ZDR) eligibility list, and the Claude API supplies the values to verify it. Each version returned by the beta Python SDK call `client.beta.user_profiles.eligibility_lists.list` (beta `platform-efs-attestation-2026-11-05`) has `type`, `id`, `policy`, `created_at` and a `file` object:

```json
{
  "type": "eligibility_list",
  "id": "elst_011CZkZEw1jJdr7oATSiWoB2",
  "policy": "efs_edc_20261119",
  "file": {
    "size_bytes": 8012345,
    "sha256": "9f86d081884c7d659a2feaa0c55ad015a3bf4f1b2b0b822cd15d6c15b0f00a08"
  },
  "created_at": "2026-12-01T17:00:00Z"
}
```

Before matching any customers against the file, the developer compares its size with `size_bytes` and its SHA-256 hash with `sha256`. A difference in either value means downloading the whole file again.